Thirty-six soil sensors report to a vineyard's irrigation agent, which queries all of them in a single step. The developer has heard that the cache looks back only a short way and fears that so many calls and results will break it.

On the Claude API they won't. A prompt cache breakpoint (a block marked with `cache_control`) walks backward at most 20 positions to find an earlier cache entry, and positions are not always single blocks. A run of consecutive `tool_use` blocks counts as one position, and a run of consecutive `tool_result` blocks counts as one too. The thirty-six parallel calls and their thirty-six results take up two positions, so the previous request's entry stays inside the lookback window.

Other content is the risk: a turn adding more than 20 positions through long sequential tool loops or many text/image blocks can still cause a silent miss.